Priya maintains an open-source date-parsing library, and most of her evenings go to two chores. She answers questions that people post on issues, and she makes small changes that reviewers request on pull requests. She wants an assistant that works where those conversations already happen, on GitHub.

Claude Code Action fits that need. It lives in the GitHub repository anthropics/claude-code-action and is described there as "a general-purpose Claude Code action for GitHub PRs and issues that can answer questions and implement code changes." The description covers both of her chores and both of the places where they arise. Because the action is general-purpose, Priya can use the one action for questions on issues and for code changes on pull requests (PRs).